**Fallback, prompts, and effort: closing steps for Claude Sonnet 5.6**

Fallback, a retry of a refused request on another model, is configured near the end of every Claude Sonnet 5.6 migration, along with handling for refusals in every category. The server-side default is in beta on the platforms that support it. It takes the `server-side-fallback-2026-07-01` beta header and this field:

```json
{"fallbacks": "default"}
```

Two tuning steps follow: trying several effort levels before setting one and measuring cost, and reviewing prompts written for another model.